**I figured tool calls would need a per-tool approval format in Inference hooks. Can I approve one call and refuse another?**

The verdict covers the calls together. A tool call frame, the request that a Claude Enterprise organization's AI security server receives about tool calls, takes the same verdict body as a prompt, under the same rules; file frames share that body too. With `{"action": "allow"}`, the tool calls run and the response continues. With `"deny"`, all of the calls are stopped and the response ends with the error that a denied prompt produces, including your `deny_reason`. A deny doesn't retract anything already sent: text delivered before the first tool call is not taken back.